**Q: Hi all, newbie question. My chat app calls the Claude Messages API many times per conversation and uses a remote MCP server with OAuth. What am I responsible for on each call?**

Two things. First, the MCP connector (beta) is configured per request on the Messages API, so every call that should reach your Model Context Protocol server includes `mcp_servers` along with a matching `mcp_toolset` in `tools`. Second, the OAuth access token is yours to manage: your code obtains it, refreshes it, and passes it as `authorization_token`.

```json
"mcp_servers": [{
  "type": "url",
  "url": "https://mcp.example.com/sse",
  "name": "example-mcp",
  "authorization_token": "YOUR_TOKEN"
}],
"tools": [
  {"type": "mcp_toolset", "mcp_server_name": "example-mcp"}
]
```

The request also needs one of the connector's beta headers, such as `mcp-client-2026-11-21`.